**Q: My Claude Code `/insights` report header says `200 sessions (412 total)`. Why didn't it read all of them?**

A single run of `/insights`, the command that writes an HTML report about how you work, has a ceiling: it analyzes up to 200 sessions it hasn't seen before. It also skips very short sessions.

When sessions are left out, the header shows the analyzed count first and the total in parentheses. In `200 sessions (412 total)`, the report is based on 200 analyzed sessions out of 412. Nothing has gone wrong, and the header is telling you that the report's observations come from part of your session history on this machine.